**Q: I assumed all of Anthropic's built-in tools were beta features, so I've been hunting for a header for each one. I can't find one for memory or web fetch. What am I missing?**

Nothing is missing, because most Anthropic-provided tools on the Claude API take no beta header, and memory and web fetch are among them. Only these tool types need one:

| Tool `type` | Beta header |
| --- | --- |
| `advisor_20260301` (advisor tool) | `advisor-tool-2026-03-01` |
| `mcp_toolset` (MCP connector) | An `mcp-client-*` header that your platform accepts |
| `computer_20251124` (earlier computer use) | `computer-use-2025-11-24` |
| `computer_20250124` (earlier computer use) | `computer-use-2025-01-24` |

The stable computer use version, `computer_toolset_20260801`, needs none. Web search, code execution, tool search, bash, text editor, browser use and wait are also header-free.